A quality assurance lead worries that a converted interest calculation could return slightly different numbers from the old one. She wants to know when checks get written and who signs off on them.

In Anthropic's approach to COBOL modernization, testing and validation are defined before any code changes, during planning. AI designs preliminary function tests that verify the migrated code produces outputs identical to the legacy COBOL. Those tests are preliminary, and the human team makes three decisions about validation: whether the tests are sufficient, which business scenarios need manual validation by subject-matter experts, and what performance benchmarks the modernized components must meet. For the interest calculation, her team would review the AI-designed tests and decide whether an expert should also check it by hand, all before conversion starts.